Picture a Claude workspace with overrides on `requests_per_minute` and `input_tokens_per_minute` for one model group, and none on `output_tokens_per_minute`. This body changes just the request rate:

```json
{
  "limits": [
    { "type": "requests_per_minute", "value": 1200 },
    { "type": "output_tokens_per_minute", "value": null }
  ]
}
```

The input token override survives because it isn't mentioned, and the `null` has no effect because no override existed to clear. That is the partial-update behavior of `POST /v1/organizations/workspaces/{workspace_id}/rate_limits/{rate_limit_id}` in the Rate Limits API (Admin API), a call that Claude Platform on AWS lacks.